**I've heard the Anthropic Computer Use Demo lets you switch between old and new versions of the computer tool. True?**

That's correct. The Anthropic Computer Use Demo, in the `computer-use-demo` folder of anthropics/claude-quickstarts, supports every dated version of the Anthropic-defined computer use tools. You pick the version in the sidebar of the demo's app. If you leave it alone, the sidebar defaults to the tool version that matches the model you have selected. That default is useful because a model supports either the newest shape, `computer_toolset_20260801`, or the earlier dated versions it was trained with, which appear in the sidebar as `computer_use_*` entries.